A customer success director has to brief executives on why clients keep asking about data exports. He is not yet sure how wide the question is, and he doesn't want a reply written as if for a client.

Anthropic's customer-support plugin includes a customer-research skill that deals with this before any search starts. It tells Claude to clarify what it is actually trying to find by considering four points. Is this a factual question with a definitive answer? Is it a contextual question requiring multiple perspectives? Is it an exploratory question where the scope is still being defined? And who is the audience for the answer: the internal team, the customer or leadership? The director's request fits the exploratory kind, with leadership as the audience, whereas a yes-or-no feature check from a client would be factual and customer-bound.